# Decision guide: which search tool in Claude's ClinicalTrials.gov connector fits your question?

The ClinicalTrials.gov connector gives Claude six primary tools for the ClinicalTrials.gov clinical trial registry: `search_trials`, `get_trial_details`, `search_by_sponsor`, `search_investigators`, `analyze_endpoints` and `search_by_eligibility`. This guide compares the four search tools by the thing that your question starts from.

| Your question starts from | Tool |
|---|---|
| A condition, treatment, place, status or phase | `search_trials` |
| A company or institution that funds trials | `search_by_sponsor` |
| A need for people or sites | `search_investigators` |
| Who qualifies to take part | `search_by_eligibility` |

**General discovery.** `search_trials` is the primary discovery tool. It searches on condition, intervention (a drug or treatment name), location (city, state or country), sponsor, recruitment status such as RECRUITING or COMPLETED, and phase from PHASE1 to PHASE4. Boolean operators and medical synonym expansion are supported.

**One funder's pipeline.** `search_by_sponsor` finds every trial funded by an organization such as "Pfizer", "NIH" or "Mayo Clinic" and filters by condition and phase. It is meant for pipeline analysis, competitive intelligence and drug development tracking. A fitting prompt is "What Phase 3 oncology trials is Pfizer currently running? Show their cancer pipeline".

**Investigators and sites.** For site selection or investigator verification, `search_investigators` identifies the principal investigators and research sites active in a therapeutic area. Its output covers names, roles, institutional affiliations, facility locations and the associated trials.

**Patient criteria.** Clinical research coordinators screen with `search_by_eligibility`, which matches demographic and clinical criteria (age, sex) and searches for keywords inside the inclusion/exclusion text, for example "BRCA mutation", "HbA1c > 8%" or "ECOG 0-1".